DXC Technology tested Claude against other models before adopting it, and Anthropic's case study lists what DXC found, without naming model versions. On commercial claims files, which can run hundreds of pages, Claude held context where others, in Bill Pieroni's words, "just lost the thread." First-pass correctness on complex logic was better and came without the retry loops other models needed. Instruction adherence held on DXC's ten-case demo, and explanations were ready for a compliance officer to sign off on without a translator.